SEP-990, the Model Context Protocol (MCP) proposal created on 2025-06-04 for enterprise identity provider controls in OAuth, outlines an authorization flow with five participants. They are the browser, the MCP client, the MCP authorization server, the MCP resource server and the enterprise identity provider (IdP). The outline shows the design as accepted at Final status, while the current MCP specification and changelog define the authoritative requirements.